**Onboarding memo: how we reason about server-side fallback costs**

Welcome to the team. Our Claude API requests use server-side fallback, a beta feature (header `server-side-fallback-2026-07-01`) that retries a refused request on another model and gives us one response. Here is the cost model to keep in mind when you change those requests.

Think in attempts. An attempt is one model's try at the request. The feature itself is free of any added fee, so a request costs the total of its billable attempts, and each one is priced at the rates of whichever model ran it. The attempt that answers is always on the bill. An attempt that couldn't start never is, and neither is one skipped by sticky routing, which bypasses the first model on later turns when we keep sending `fallbacks`.

Since the price follows the model, we list our fallback models by name in `fallbacks`. That way we know in advance which prices can apply. The cost of that choice is upkeep: keeping the list current is our job.

Each entry in the list also has its own controls. `max_tokens` or `output_config.effort` limits how much that fallback model writes. `speed` set to `null` keeps the attempt at standard speed and prices, which matters because an attempt running in fast mode is billed at fast mode pricing.

One detail surprises people who work on our streaming endpoints. If the first model writes some text before the handoff, those tokens are counted as its output and then counted again as input to the fallback model. Expect to see them in both places.